**From opened pull request to line-level comments**

Review comments attached to specific lines of code are the last of five stages. The process begins when a pull request is opened and Claude (Opus 5.6 by default) analyzes the diff. Next it reviews the changes in context for purpose and security implications, then generates findings that carry detailed explanations, severity ratings and remediation guidance. A filter drops findings that are low-impact or prone to being false positives before anything is posted. This sequence is the documented workflow of Anthropic's claude-code-security-review GitHub Action.